The Zoom Phone source map, a reference file in the Zoom Phone skill of the partner-built Zoom plugin for Claude (GitHub repository anthropics/knowledge-work-plugins), lists the 12 documentation pages that were processed: `call-data.md`, `call-handling.md`, `create-app.md`, `first-app.md`, `integrate-with-zoom-phone.md`, `migrate.md`, `outbound-call.md`, `outbound-sms.md`, `smart-embed-guide.md`, `smart-embed.md`, `start.md` and `webhook-migrate.md`. Two of them concern Smart Embed and two concern migration.